**Splitting one large change across isolated workers in Claude Code**

A single big change can be divided among several workers that each edit a private copy of the files. Claude Code offers this ready-made: Claude breaks the change up across between 5 and 30 subagents, each in a worktree (its own git checkout). No new way of coordinating is involved, since the feature simply bundles subagents with worktrees. It is delivered as a skill, and its name is `/batch`.